**A teammate just pinged me saying "Zoom gave me a scope error" and nothing more. What details should I ask for before we try to fix it?**

Ask for three things, which the Zoom plugin's Token and Scope Troubleshooting guide tells you to capture because scope errors are specific to the endpoint being called. First, the HTTP method and path, for example:

```
GET /v2/users/me/token?type=zak
```

Second, the complete error response body that Zoom returned. Third, the token's `scope` string, if the token response included one. With those in hand, the guide's next step is to map that endpoint to the scopes it requires.